A developer at a property management company must update the scheduled checker for Anthropic's access records and worries about losing history or breaking existing checks.

For the Access Transparency transparency log (beta), upgrading `axt-verify`, Anthropic's open-source verifier, keeps the existing setup. A new leaf version, a new fixed set of fields per log entry, needs a release that rebuilds it. The developer checks the current release and installs the newest with the same command as before (Go 1.27 or newer):

```bash
axt-verify version
go install github.com/anthropics/axt-verify/cmd/axt-verify@latest
```

The job keeps the same `--org`, the same `--state` file and the same schedule. Upgrading early is safe: the newer release also rebuilds earlier leaf versions, so before the log starts writing the new version it verifies the log as before. Version `0x02` needs `v0.2.0` or later.